# One conversation or many agents: what changes in a Claude Managed Agents workflow run

An agent that faces hundreds of documents to review has more material than one conversation can carry. Dynamic workflows, a beta feature of Claude Managed Agents (beta header `managed-agents-2026-04-01`), lets the agent write a program for the job you described. The program is called a workflow. It launches other agents, gathers their results and combines them. Each execution of the program is a workflow run.

The table shows where each responsibility sits once a run has started.

| Question | Answer in a workflow run |
|---|---|
| What executes the workflow? | The server, in the background |
| How is the work staged? | The workflow can split it into phases, which are named stages such as "Read the contracts" |
| Where does each agent work? | In a session thread of its own, which the server creates when the workflow needs one |
| Who writes an agent's prompt? | The workflow program |
| Who receives an agent's result? | The workflow program, not the agent that the session runs |
| Who picks the next agents? | The workflow program, which can also forward one agent's result to another |

The first three rows correspond to a run's three layers: the run, its phases and its agent threads.

Because the program steers the run, the agent on the session's primary thread isn't tied up. It may carry on with other work, look in on the run, or finish its turn while the run continues. One session can also have more than one run open at a time. Your client watches all of them on the session's event stream, and phase events tell it how far each run has progressed.